**Q: Okay, my delegating agent exists in Claude Managed Agents and I have an environment ready. What call gets it running, ideally with some limit on spend?**

Create a session for it. With `agent` as the agent that has the `multiagent` block and `env` as your environment, the Python call is:

```python
session = client.beta.sessions.create(
    agent=agent.id, environment_id=env.id, async_tools={"type": "enabled"},
    budget={"type": "limit", "max_list_cost": {"amount": "2500", "currency": "USD"}},
)
```

The budget's `amount` is in cents, so "2500" caps the session at $25.00, workflow runs included. You create one session and read one stream, and the subagents run as threads inside it, sharing its container and filesystem. The SDK sends the `managed-agents-2026-04-01` beta header automatically, and multiagent needs no additional header.